An agent that prepares climate datasets used to download files and install packages freely. Its owner then put a proxy in front of the agent's machines to keep an API key hidden. API calls work, but every download now fails, and she is tempted to allow a whole domain with an asterisk.

This follows from how `cma-egress`, the egress gateway in self-hosted Claude Managed Agents, works. While it is on, sandboxes reach the internet only through it. It connects only to hosts in the server's `egress.allowed_hostnames` setting.

Wildcards are not an option. She lists exact public hostnames, covering the API and every host that her agents' commands download from. In the Kubernetes server values file, `cma-server-values.yaml`, the list looks like this, with one line added per host:

```yaml
server:
  config:
    egress:
      allowed_hostnames:
        - api.github.com
```